After grouping PagerDuty and Datadog access into one named set, site reliability manager Aisha asks Claude in `#incidents` for recent alerts. Claude has no access to either tool, though both appear on the set's page.

A Claude Tag bundle applies nowhere until an admin turns on a row or adds a place under **Where it applies**. The switch in the **Slack** row applies the bundle in every workspace and channel, and the switch in a workspace's row applies it in that workspace. For one channel, Aisha clicks **Add place**, chooses `#incidents` under **Where**, clicks **Add**, and then **Save changes**.

She can also work from the other direction: open the channel's page from the **Channels** tab in **Organization settings > Claude Tag**, click **Add** under **Claude's access**, and select **Bundle**. Workspace pages offer the same route.